**Q: My understanding is that Assembled Assist isn't locked to a single model and can fail over if there's an outage. Correct?**

That's right. Anthropic's case study of Assembled describes Assist, its Claude-powered AI agent and copilot for customer support, as having a multi-model architecture that enables seamless failover during outages. Failover means shifting work to another model when one becomes unavailable. The case study also lists a secure failover architecture for enterprise reliability. It reports one such switch: during a critical competitor outage, Assembled moved to Claude in 20 minutes.